A developer maintaining a desktop agent app already parses the workflow catalog that an MCP (Model Context Protocol) server returns. One stored item looks out of date, and he is about to write a second parser and re-download the entire catalog to update it.

Neither step is needed with the MCP Skills extension (`io.modelcontextprotocol/skills`), which serves skills, meaning directories with a `SKILL.md` file and optional supporting files. Calling `skills/get` with the skill's URI also works as a refresh for an entry the client already holds.

The response places the entry under `result.skill`, and it has the same shape as an item from `skills/list`: `uri`, `frontmatter` and `resources`. His existing parser therefore applies unchanged. Next to the entry come `resultType: "complete"`, `ttlMs` and `cacheScope`. The two cache fields describe freshness and sharing and give no content integrity. This describes protocol revision `2026-07-28` or later.